People who have never built a 3D model can still begin making models for SketchUp through a conversation with Claude, since getting started calls for no modeling experience. That claim comes from the Claude marketplace entry for Trimble SketchUp, and it describes the SketchUp connector for Claude, in which Claude generates models from the user's description of what to build.